The Compliance API Activity Feed, when a read returns no `anthropic_access` events, supports a limited conclusion: Anthropic personnel show no access to the data that Access Transparency covers. Two cautions apply. An event may still come in, up to 2 business days after the access it records. And on Claude Platform, the empty result says nothing about data in customer-owned storage (your own bucket), because that data currently has no Access Transparency record.